**Q: Our last company-wide software launch fizzled out halfway. Does Anthropic's guide to Claude in sales say anything about what goes wrong, and is there something practical to start from?**

It addresses both. Anthropic's guide "Building an AI-native revenue organization," published September 15, 2026, covers the pitfalls that stall org-wide rollouts of Claude, and it provides checklists for getting started. The pitfalls and checklists accompany the rest of the guide's contents: a maturity model, the setup decisions to make before a pilot, a rollout plan with the phases set up, pilot and scale, and a method for measuring return on investment. The guide is aimed at revenue leaders and is listed under the product Claude Cowork.